The clinical-trial-protocol skill in Anthropic's anthropics/healthcare GitHub repository drafts intervention details in Step 3, whose instructions are in `references/03-protocol-intervention.md`. For protocol Section 6.2, Dose Modifications, that file gives Claude four dose reduction guidelines. The dose drops by one level for specified toxicities. The protocol states a maximum number of reductions, typically 2-3 levels. A reduced dose is never re-escalated. If toxicity comes back at the lowest dose level, the study drug is permanently discontinued.